**Q: I added `example.corp` to `NO_PROXY`, but the agent still proxies `api.example.corp`. I thought a domain covered its subdomains?**

In the Claude Desktop on 3P agent, which is the Claude Code engine that runs your sessions, a bare hostname in `NO_PROXY` matches that exact host and nothing else. Your entry exempts `example.corp` from the proxy but not `api.example.corp`.

Add a leading dot to cover the domain together with its subdomains: `.example.corp` matches both `example.corp` and `api.example.corp`. You can also narrow an entry. One written in the form `host:port` matches that host on that port only, so requests to the same host on another port aren't exempted by it.